**Q: I'm in-house and haven't seen any matter prompts from diligence-issue-extraction. Matter workspaces are off for me by default, correct?**

Correct. In this skill from the corporate-legal plugin of Anthropic's claude-for-legal repository, Claude checks `## Matter workspaces` in the practice-level CLAUDE.md. For in-house users `Enabled` defaults to `✗`, so practice-level context is used and the matter machinery stays invisible.

With workspaces enabled and no active matter, Claude is told to ask which matter the work is for, inviting you to run `/corporate-legal:matter-workspace switch <slug>` or say `practice-level`. It then loads the active matter's `matter.md` for context and overrides, and writes outputs to `~/.claude/plugins/config/claude-for-legal/corporate-legal/matters/<matter-slug>/`. The skill also instructs Claude never to read another matter's files unless `Cross-matter context` is `on`.